"Dropped thinking blocks" names a cause of cache invalidation in Claude prompt caching. When the Claude API drops a thinking block that isn't preserved on a given request, the cached prefix changes from that block's position onward for that request. The messages cache is the only level invalidated; tools and system caches remain valid. Thinking blocks that the receiving model can read, and that are passed back unchanged, keep the cache intact.